**Five mistaken beliefs about finishing a forward proxy setup for an MCP tunnel**

These corrections apply to MCP tunnels in Claude Enterprise that reach Anthropic through an HTTP forward proxy.

**"Verify passed, so traffic uses the forward proxy."** A tunnel client that has no forward proxy address connects directly and passes the same connection checks. It disconnects once the egress policy or network team shuts the direct route.

**"`SKIP` in the `doctor` output means something is broken."** The `path` lines from the tunnel client's `doctor` command begin with `SKIP` because the `auth` check does the connection test. A pass needs, for each of the two `relay.anthropic.com` hostnames, a `path` line that names the forward proxy and an `auth` line beginning with `OK`. Anything else means stop, fix, and rerun.

**"Deleting the Secret revokes the setup token."** On Helm, `kubectl -n mcp-tunnel delete secret tunnel-setup` removes only the stored copy, and revocation remains an Owner's job. Keep the `certificates.setupTokenSecret` value, since upgrades and syncs work without the Secret. Docker Compose installs skip the command.

**"Revoking the token undoes what it did."** A certificate authority (CA) that the token added stays on the tunnel. For each setup token, an Owner compares the installs' printed fingerprints with **Certificates** on the tunnel's page. A tunnel that never had a setup token skips this.

**"Revoking an unknown CA closes the matter."** Work with an Owner through the procedure for revoking an unused certificate, which begins by ruling out an old CA that an install still serves. If the CA has no explanation after that check, the response for a compromised MCP tunnel is also required, even when the Owner has revoked the CA.